# Sending Claude Activity to Security Operations Tools

The Claude Compliance API lets security and compliance platforms pull in Claude activity, so that a team can monitor Claude from the tools it already runs. It is available to Claude Enterprise plans and Claude Platform customers. Part of what it delivers is the activity feed, a stream of events such as user logins, admin actions, and configuration changes in Claude Enterprise. Four integrations show how security operations products put Claude activity to work.

**Splunk, a Cisco Company,** takes in four kinds of Claude Enterprise data: audit, usage, cost, and spend-limit data. It collects them through the Compliance API together with related Claude APIs. Events arrive CIM-normalized, meaning mapped to Splunk's Common Information Model, and the integration includes ready-made detections and dashboards for security auditing, governance, and usage and spend analytics.

**Sumo Logic** covers two products. Activity logs from Claude Enterprise and from Claude Platform both flow into the Sumo Logic Intelligence Operations Platform, which offers real-time monitoring along with automated detection, investigation, and response.

**Vega** ingests the organization's Compliance API activity feed and converts it to a common security schema. Analysts can then search Claude audit events, run detections on them, raise alerts, and investigate them next to their other security telemetry.

**Sysdig** has a narrower focus. It detects suspicious activity on Claude credentials and matches it to runtime and security events from the same machine. An isolated API alert becomes evidence of misuse, which gives responders the context to act on real threats.

In a Claude Enterprise organization, only the Primary Owner can enable the Compliance API, from Organization settings > API. An access key is then created and the security platform is connected.